**An old chat resurfaced with no new messages. Bug?**

*My incremental Compliance API export (Claude Enterprise, `order_by=updated_at`, saved cursor) returned a months-old chat. Nobody wrote in it.*

That's expected. A new message is only one of three changes that put an older chat back ahead of your saved cursor. The others are a move into or out of a project and deletion in claude.ai. A rename or other edit is not guaranteed to have that effect.

Check `deleted_at` first. If it's populated, record the chat as deleted rather than updated, because it has no content left to fetch. In every case, process results idempotently by chat `id`, so that a reappearance updates the existing record instead of creating a duplicate.